A team on Claude Platform on AWS that wants an agent to reply during tool calls can pick Claude Fable 5.2, 5.1 or 5; Claude Opus 5.6, 5.5, 5 or 4.8; Claude Sonnet 5.6, 5.5 or 5; or Claude Haiku 5.5. Teams on the Claude API or Claude Models on Google Cloud (Anthropic managed) have those models plus Claude Mythos 5.2, 5.1 and 5, which aren't listed for AWS. The feature is async tools in Claude Managed Agents, and it is in beta on all three platforms.